To publish an n8n workflow from a conversation with Claude, or to unpublish one, a user has a separate tool for each direction. Publishing goes through `publish_workflow`, while unpublishing goes through `unpublish_workflow`. These two tools come with the n8n plugin in the Claude marketplace, whose listing describes it with the words "Access and run your n8n workflows".